**Q: The MCP server we connected in Claude Managed Agents exposes far more tools than this agent should touch. Can I permit just one or two of them?**

You can, with an allowlist on the `mcp_toolset`, the entry in `tools` that grants access to an MCP (Model Context Protocol) server. Turn everything off through `default_config`, then switch individual tools on in `configs`:

```json
{
  "type": "mcp_toolset",
  "mcp_server_name": "linear",
  "default_config": { "enabled": false },
  "configs": [
    { "name": "<tool name>", "enabled": true }
  ]
}
```

Replace `<tool name>` with the bare name that the server reports for the tool, and add one entry per tool you want. Tools that you don't list fall under `default_config` and stay disabled.